Inside a supermarket chain's IT department, a BI developer has been asked to load coding-assistant activity into the company warehouse every night. The chain is a Claude Enterprise organization, and its engineers log in to Claude Code with their claude.ai accounts. His first script calls `/v1/organizations/usage_report/claude_code`, and none of those engineers appear in the results.

That endpoint belongs to the Claude Code Analytics API, which does not return usage from subscription sign-ins, because such usage is attributed to the claude.ai organization. The interface that fits is the Claude Enterprise Analytics API, which reports Claude Code activity for the claude.ai users of a Claude Enterprise organization.

The switch also changes credentials: the Claude Enterprise Analytics API takes an Analytics API key instead of an Admin API key. It is not available on other plans, so a subsidiary on the Team plan would need the Analytics dashboard in claude.ai or OpenTelemetry export.